**Meridian's "Simplify extraction prompt" pull request**

In Claude Academy's Meridian example (August 2026), a pull request named "Simplify extraction prompt" removed two rules: return null when a report gives no top risk, and quote the line the risk comes from before answering. The smoke eval, 10 cases run on Claude Haiku 4.5 for each pull request, scored 80% against an 88% threshold. In two reports with no risk section, the model named a risk anyway. Because the check was required, the merge stayed blocked until the prompt was fixed, and no customer saw the broken version.